Shoppers using a furniture retailer's in-store kiosk walk away if an answer lags, so the requests ask Claude Opus 5 for quicker output with `speed: "fast"`. The team plans to swap the model ID to `claude-opus-5-6` on Friday and assumes the worst outcome is a slower reply.

The worse outcome is a failed request. `speed: "fast"` selects fast mode, and when fast mode isn't available for a Claude Opus 5.6 request, sending it returns an error. Availability should be checked before the switch, for the platform that the kiosk calls.

Claude Opus 5.6 has fast mode on Claude Models on Google Cloud (Anthropic managed) and on Claude Models on Google Cloud (Google managed). If the kiosk's traffic goes somewhere that lacks it, the team can use Claude Opus 5.5 or move the request to standard speed.